**Q: `max_items = 0` on `anthropic_service_accounts` returns an empty list, correct?**

Not correct. In the Anthropic Terraform provider's `anthropic_service_accounts` data source, `max_items` is an optional Number argument that sets the maximum number of items to fetch, and 0 is treated the same as leaving it unset: all items are fetched. To cap the result, give it the largest number of service accounts you want back:

```hcl
data "anthropic_service_accounts" "capped" {
  max_items = 10
}
```

This block fetches at most 10 service accounts into the read-only `items` list. Removing the `max_items` line, or changing the value to 0, removes the cap.